An agent on Claude Managed Agents can chain its enabled tools by writing a brief script that runs inside the session's own sandbox, such as a loop around this call:

```
await web_search(...)
```

This built-in capability of the toolset is called programmatic tool calling. It has no entry of its own among the eight per-tool `configs` names, which are `bash, edit, glob, grep, read, web_fetch, web_search, write`, so it is not individually configurable. The Chat SDK × Managed Agents quickstart notes that it appears in the logs, without having been enabled, under the name `repl`.